**Q: I was told Claude's thinking is uncacheable, so I left it out of my input token estimate for cached multi-turn chats. Fine?**

A: Your estimate will run low. What Claude prompt caching disallows is marking a thinking block (the block holding the model's reasoning) directly with `cache_control`. The block can still end up in the cache: when thinking blocks sit in previous assistant turns, they can be cached together with the content around them.

Once cached that way, they are counted as input tokens each time they are read from the cache. Place `cache_control` on a cacheable block, such as a text block, or use automatic caching, and include earlier thinking blocks in your token estimate.